`updatedAt` and `archivedAt` are timestamp properties in the Anthropic PHP SDK (1.0.0+) for Claude Managed Agents. The first belongs to an entry in an agent's version list, and the second belongs to an archived agent. Both hold date-time objects, so they have a `format()` method that turns them into text, for example with `DateTimeInterface::ATOM`.

```php
$archived = $client->beta->agents->archive($agent->id);
echo $archived->archivedAt->format(DateTimeInterface::ATOM);

foreach ($client->beta->agents->versions->list($agent->id)->pagingEachItem() as $version) {
    echo $version->updatedAt->format(DateTimeInterface::ATOM);
}
```